Every number, quote and source URL in an earnings preview has to come from somewhere reliable, and one skill names saved files as that place, not recall of the earlier conversation. For this reason it requires Claude to load all intermediate files from `/tmp/earnings-preview/` with `cat` ahead of Phase 7, the step that generates the HTML report. It warns that skipping the read means the report "WILL contain errors". The skill is `earnings-preview-single`, from the S&P Global plugin.